Helping users "find the right stay at the right price" is the aim that the Trivago listing in the Claude marketplace states for its hotel search. According to that listing, AI assistants get an efficient way to offer this help. The component that the listing credits with providing it is the trivago MCP server.